"Know everything about your prospects & customers with CRMx" is a tagline found in the Claude marketplace on claude.com. It introduces a Connector that gives Claude direct access to richly-structured customer data in an AI-Native customer relationship management (CRM) system, one that says it builds its data from emails, chats and meetings. The tagline belongs to the marketplace listing for Day AI.